**Q: Compile step is configured, now the linker. What goes in there for a Zoom Meeting SDK app?**

Two linker settings are needed, per the Meeting SDK Windows reference in the partner-built Zoom plugin for Claude (Anthropic's knowledge-work-plugins repository). In Visual Studio's Linker settings, General → Additional Library Directories takes the SDK's `lib` folder and the vcpkg `lib` folders for jsoncpp and curl:

```
$(SolutionDir)SDK\$(PlatformTarget)\lib
C:\vcpkg\packages\jsoncpp_$(PlatformTarget)-windows\lib
C:\vcpkg\packages\curl_$(PlatformTarget)-windows\lib
```

Input → Additional Dependencies then takes three entries:

```
sdk.lib
ws2_32.lib
%(AdditionalDependencies)
```

The vcpkg paths assume that vcpkg, the C++ package manager, was cloned to `C:\vcpkg` as the reference instructs.